Indexing documents and searching across them is covered by eight tools in a Claude marketplace plugin. Four names refer to the index itself: `createIndex`, `syncIndex`, `getIndexStatus`, and `listIndexes`. The other four, `findFilesInIndex`, `grepFileFromIndex`, `readFileFromIndex`, and `retrieveFromIndex`, echo the search operations in the plugin's listing, which are locating relevant files, grepping for pattern matches, reading a file in full, and hybrid retrieval. These tools are part of LlamaParse.